**Q: I have a credential in a vault that uses MCP OAuth. Does the Anthropic Python SDK have a call to validate it?**

Yes, in beta. The method is `client.beta.vaults.credentials.mcp_oauth_validate(credential_id, *, vault_id)`. It sends POST /v1/vaults/{vault_id}/credentials/{credential_id}/mcp_oauth_validate. The result is a `BetaManagedAgentsCredentialValidation`, which is a different type from the `BetaManagedAgentsCredential` that `retrieve` returns. Pass the credential's ID first. The `*` in the signature makes `vault_id` keyword-only, so it must be given by name, and the method takes no other parameters.

```python
# client is your Anthropic Python SDK client
validation = client.beta.vaults.credentials.mcp_oauth_validate(
    credential_id,
    vault_id=vault_id,
)
```